**My understanding is that in Clinical Trial Forecast the checklist workers write the items/*.json files for each trial themselves. Is that how it goes?**

No. In the Clinical Trial Forecast skill from the anthropics/life-sciences repository, each checklist worker group's answer goes into one file per trial, `analyses/<NCT>/groups.json`, where `<NCT>` stands for the trial's NCT id. The tools then take over and write `analyses/<NCT>/items/*.json` and `groups/*.md`. This belongs to the trial card phase, in which a fact card is written for each key trial from a 24-item checklist. The brief for the card step is the place a helper is pointed to for more on `groups.json`.